Before letting a script switch on a design tool's connector, an operations lead at an architecture firm wants to know what staff will see, and who gets access straight away.

Approve Connector Request, in the Claude Admin API's beta Connectors API, has a fixed outcome. It enables the connector exactly as an owner would in claude.ai when choosing no options. The connector takes the name and URL of its directory listing. It is enabled without managed sign-in, and it receives no RBAC Role assignment. As a result, members whose role grants all connectors can use it at once.

The lead therefore reviews which roles grant all connectors before calling `POST /v1/organizations/connector_requests/{directory_connector_id}/approve` with the header `anthropic-beta: ce-connectors-2026-09-16`. The endpoint exists for Claude Enterprise organizations only, not for Claude Platform (Claude Console) organizations or those with HIPAA readiness enabled.